# First-week checklist for an administrator setting up EFS

This checklist is for someone preparing an organization to offer Enterprise Frontier Safeguards (EFS) to its customers through the Claude Console. Each item names what to verify when a setting is refused or a control doesn't show.

- [ ] **The Compliance API is on.** While it is off, Anthropic refuses both turning on EFS and turning off Anthropic Human Review for a workspace.
- [ ] **The workspace is not the Default Workspace.** The same two changes are refused there, so pick another workspace.
- [ ] **Configure appears on the Programs page.** If it doesn't, check your access to EFS.
- [ ] **EFS eligible appears.** If it doesn't, confirm that you hold the Organization Admin role and that your organization accepted the EFS terms. When both hold and the control is still absent, ask your Anthropic account team.
- [ ] **Encryption keys appears.** If it doesn't, confirm the Organization Admin role again, and look at the **Data retention** page to see that **Organization** is selected. If a day has passed since you got access to EFS and the control is still missing, ask your account team or contact support.
- [ ] **At least one user profile exists.** The checkbox **Use this workspace exclusively for one of your customers** depends on it, so create the customer's user profile first. Use the API for this if **Add user profile** is missing. Should the checkbox stay hidden afterward, ask your account team.

Two of these controls, **EFS eligible** and **Encryption keys**, share the role check, so confirming the Organization Admin role once covers part of both items.